**Q: Since moving to Claude Opus 4.6, one tool gets called constantly. My system prompt says "CRITICAL: You MUST use this tool when..." because I thought Claude needed shouting at. What changed?**

Claude Opus 4.5 and Claude Opus 4.6 respond more strongly to the system prompt than the models before them. Forceful wording was a way to fight undertriggering, where a model fails to use a tool or skill when it should. On these two models the same wording might cause the opposite problem, overtriggering, where the tool or skill is used too readily.

Soften the language. Replace the capitalized demand with ordinary phrasing:

```text
Use this tool when...
```

Check the rest of the prompt for similarly aggressive lines about tools or skills, and tone those down as well.